**Q: I'm new to Claude Code and just found the Stagehand plugin. Can it really click things and type into forms, or does it just read pages?**

It can act on pages as well as read them. With the Stagehand browser automation plugin, Claude can navigate pages, fill forms, click buttons, extract data and take screenshots. You request all five from your conversation with Claude in Claude Code, in ordinary language. For example, the plugin's marketplace listing suggests the prompt "Fill out the contact form on example.com with my details" for form filling, and "Extract all product prices from this e-commerce page" for pulling data out of a page.